A hook in Claude Code is code that actually runs, which makes it the right home for a rule Claude must not be able to skip. The `CLAUDE.md` file and skills work differently: both are instructions that Claude follows. If skipping a rule is unacceptable, it should not be left to instruction-following, so it belongs in a hook rather than in either of those two places.